**What score does a timed-out case get?**

*Eval for a Claude app. Case hits my total-time limit. Write 0 and move on?*

Don't write a zero. Fail the case and record it as a timeout, so it stays distinguishable from an answer that was graded and found wrong.

Be aware, too, of what your per-case wall-clock ceiling actually accomplishes. It frees the concurrency slot and prevents any further retries of that case. It cannot abort the underlying request, so the timed-out call may continue running in the background after your runner has moved on to other cases. A timeout record tells you the runner stopped waiting, and it doesn't prove that the request itself stopped.